**A pairing conversation about MCP tokens in Claude Managed Agents, PHP edition**

*Ravi:* I declared Slack's MCP server on our agent, and I can't see where the OAuth token goes in `agents->create`.

*Marta:* It doesn't go there. In Claude Managed Agents, which the PHP SDK exposes as a beta API, authentication for an MCP server is kept in a vault, a separate store of credentials.

*Ravi:* How do I get one?

*Marta:* Look under `$client->beta->vaults`. `create` makes the vault, `credentials->create` puts a credential in it, `credentials->update` rotates that credential later, and `archive($vault->id)` archives the vault. Creation accepts a `displayName` and a `metadata` array, so a vault can represent a single end user:

```php
$vault = $client->beta->vaults->create(
    displayName: 'Alice',
    metadata: ['external_user_id' => 'usr_abc123'],
);
echo $vault->id . "\n"; // "vlt_01ABC..."
```

*Ravi:* So vault IDs start with `vlt_`. What does the Slack token look like once it's inside?

*Marta:* It's a credential of type `mcp_oauth`. I'll put the refresh token, token endpoint, client ID, scope and `token_endpoint_auth` in an array called `$refresh` to keep this short:

```php
$client->beta->vaults->credentials->create(
    vaultID: $vault->id,
    displayName: "Alice's Slack",
    auth: [
        'type' => 'mcp_oauth',
        'mcp_server_url' => 'https://mcp.slack.com/mcp',
        'access_token' => 'xoxp-...',
        'expires_at' => '2026-04-15T00:00:00Z',
        'refresh' => $refresh,
    ],
);
```

*Ravi:* What ties that credential to Slack's server?

*Marta:* The `mcp_server_url` key names the server the credential is for.

*Ravi:* And what ties it to a session?

*Marta:* The `vaultIDs` argument of `$client->beta->sessions->create`. Pass `vaultIDs: [$vault->id]` and that session gets Alice's credential, while the agent definition stays free of tokens.